Juno, a voice and text health assistant for people with chronic illness, runs on a mix of Claude models, each with its own job. Claude Sonnet carries the everyday conversation, meaning the daily check-ins where someone describes how they feel. Claude Opus takes the tool calls where accuracy matters most. Claude Haiku reads each conversation's transcript, extracts symptoms and patterns, and scores them on Juno's own severity scale. The Juno case study does not give version numbers for these models.